`group_by[]` is an optional array query parameter on the Claude API's legacy Messages usage report, `GET /v1/organizations/usage_report/messages`. It accepts any subset of `account_id`, `api_key_id`, `context_window`, `inference_geo`, `model`, `service_account_id`, `service_tier`, `speed` and `workspace_id`. Once one or more groupings are set, a time bucket's `results` list may contain multiple usage items. Any of these nine fields that the report is not grouped by comes back as `null` in the results.

```bash
curl -G https://api.anthropic.com/v1/organizations/usage_report/messages \
    -H 'anthropic-version: 2026-10-21' \
    -H "Authorization: Bearer $ANTHROPIC_API_KEY" \
    -d 'starting_at=2025-08-01T00:00:00Z' \
    -d 'group_by[]=model'
```